A strategy analyst at a renewable energy developer helps assemble the all-staff recap. The shared drive fills with new files daily, and he asks which of them are worth pointing the whole company toward.

According to the company newsletter guide in the internal-comms skill of Anthropic's anthropics/skills GitHub repository, Claude can link new documents that were published in the last week or two and got a lot of attention. The guide also describes what kind of documents these should be: things like company-wide vision docs, plans for the upcoming quarter or half, and things authored by critical executives.

So the analyst checks a file's age, the attention it drew and its type. A widely read plan for next quarter, published last week, fits the guide's description and can be linked from a bullet.